A scheduled task in Claude Desktop can run a Claude in Chrome workflow, such as an inbox cleanup, on a schedule. To set one up, open Claude Desktop and create the scheduled task with the same prompt used for the workflow, adding a line that asks Claude to use Claude in Chrome. Set the task to require your computer. The task works only while the computer is awake, with both Claude Desktop and Chrome open.